**My understanding is that Claude for Manufacturing only applies data clean-up fixes we've signed off on, even when it runs overnight. Have I got that right?**

You have. Claude for Manufacturing keeps a list of approved normalizations, which are fixes to how values are spelled or formatted. The list isn't asked about at onboarding. Instead the `data-consolidate` skill adds one row per rule each time the user says yes to a fix. From then on, every run, whether attended or overnight, applies the rules on that list and no others. A row in the list looks like this:

```markdown
| Rule | Source spelling | Matches | Approved by | Date |
|---|---|---|---|---|
| leading zeros | `451` | `00451` | J. Okafor | 2026-10-13 |
```